A Claude Managed Agents agent whose job doesn't involve the web should have both web tools switched off. Fetching and searching are separate tools, so disabling them takes two entries in the per-tool settings of the agent toolset (`BetaManagedAgentsAgentToolset20260401Params` in C#):

```csharp
Configs =
[
    new BetaManagedAgentsWebFetchToolConfigParams { Enabled = false },
    new BetaManagedAgentsWebSearchToolConfigParams { Enabled = false },
],
```

The first beta type, `BetaManagedAgentsWebFetchToolConfigParams`, covers web fetch, and `BetaManagedAgentsWebSearchToolConfigParams` covers web search.